**A single 3xx response stops span delivery**

One 3xx response from an OpenTelemetry collector, such as a 301, immediately disables the Claude API telemetry destination that points to it. A telemetry destination is the endpoint an organization registers to receive its workspaces' spans. The API doesn't go on to the redirect target, and it doesn't wait for a run of failures before acting. Afterward the destination's `state` has type `disabled`, and `state.reason` has type `redirect`.